**Q: Just installed Claude Code in VS Code and I'm completely new to this. Is there some kind of built-in tutorial that shows me around?**

There is a guided tour, and it runs inside VS Code. Start it from the Command Palette, the editor's searchable list of commands:

1. Press `Cmd+Shift+P` on a Mac, or `Ctrl+Shift+P` on Windows or Linux.
2. Run the command **Claude Code: Open Walkthrough**.

The Claude Code extension calls this tour a walkthrough, which is the word to look for in the command's name. When you're ready for a real conversation afterward, open any file in your project and click the Claude icon at the top right of the editor to bring up the chat panel.